The feature-risk-assessment skill of Anthropic's Product Counsel plugin (`product-legal`) lays out its assessment in six parts. Part one, "What we're assessing", is a single paragraph covering what the feature does, what is new about it, and why it was escalated to a full assessment. Part two sets out the risks. Part three describes the regulatory landscape, if relevant, and part four covers precedent, if any exists. Part five presents options, and part six gives the recommendation.